# Decision guide: which setting controls telemetry for which Claude product

Administrators meet OpenTelemetry settings in several places, and each one reaches different sessions. Start from what you want to monitor.

**Claude Code for all users.** Put the variables in the `env` block of the managed settings file:

```json
{
  "env": {
    "CLAUDE_CODE_ENABLE_TELEMETRY": "1",
    "OTEL_METRICS_EXPORTER": "otlp",
    "OTEL_LOGS_EXPORTER": "otlp",
    "OTEL_EXPORTER_OTLP_PROTOCOL": "grpc",
    "OTEL_EXPORTER_OTLP_ENDPOINT": "https://collector.example.com:4317",
    "OTEL_EXPORTER_OTLP_HEADERS": "Authorization=Bearer example-token"
  }
}
```

**Terminal sessions that already export to a console collector.** Use the Enterprise Admin Console. If **OTLP endpoint** has a value under **Telemetry & updates**, the terminal sessions exporting there don't follow endpoint, protocol, or gRPC certificate variables. The `OTEL_EXPORTER_OTLP_ENDPOINT` line in the file above would not move them off the console's collector. Changing the field in the console is the way to send their data to another destination.

**The Code tab in the Claude Desktop app.** These sessions do read the managed OpenTelemetry settings. They read them from the sources that reach each kind of Desktop session, so check which sources apply to the kind of session your users run.

**Cowork.** The admin console's Data and privacy settings has an OpenTelemetry form for Cowork under **Monitoring**. Choose it for Cowork sessions and nothing else: a collector entered there gets no data from the Claude Code terminal CLI or from the Code tab.

**The Claude API or Managed Agents.** The Claude Code setup isn't the guide for these. They have their own OpenTelemetry documentation, "OpenTelemetry for the Claude API".